**Design note: self-hosting a Python agent with the Claude Agent SDK**

**Context.** The service runs several agent sessions per container, containers may move between nodes, and each session works on its own set of files.

**Alternative considered.** Managed Agents is the option for applications that do not need the agent loop on their own infrastructure. Anthropic hosts the loop; the application sends events and gets streamed results back through the client SDKs or the REST API. Tools execute in an Anthropic-managed cloud sandbox or in a self-hosted sandbox on our infrastructure. Even with the self-hosted sandbox, the loop itself stays with Anthropic. We want to run the loop ourselves, so we host the Agent SDK.

**Working directories.** Every session passes its own `cwd` through `ClaudeAgentOptions`, and messages are consumed with `async for`:

```python
from claude_agent_sdk import ClaudeAgentOptions, query


async def summarize():
    async for message in query(
        prompt="Summarize the files in this directory",
        options=ClaudeAgentOptions(cwd="/work/session-a"),
    ):
        print(message)
```

A second session uses a different path, such as `/work/session-b`.

**Transcripts.** The default location for session transcripts is `~/.claude/projects/`. With the `CLAUDE_CONFIG_DIR` environment variable set, they go to the `projects/` directory beneath it. To persist transcripts across hosts, we configure a `SessionStore` adapter.

**Everything else on disk.** `CLAUDE.md` memory files and the other artifacts in a session's working directory require a storage strategy of their own, separate from the `SessionStore` adapter. A mounted volume and an object-store sync are both possible. We use a mounted volume.